Marcus leads a five-person commercial contracts group. How the group works has never been written down in one place: it lives in his head and in old email threads. He wants Claude to understand the practice, but he doesn't want to compose a long briefing from a blank page.

The Commercial Legal plugin for Claude Cowork has a skill for the starting point. Running `/cold-start-interview` begins an interview in which Claude learns the team's commercial contracts practice, and it then writes the team practice profile.

That profile is used elsewhere in the plugin. The `/escalation-flagger` skill reads the escalation matrix in it to route a contract issue to the right approver. Marcus adds the plugin first; if his admin manages plugins, it might not be available yet.